`jwt.token_ttl` is the token lifetime setting on an Idira Secure Workload Access (SWA) trust domain. For Workload Identity Federation with the Claude API, set it to `3600` seconds or less. The limit exists because Anthropic, by default, rejects JWT-SVIDs that last longer than that. A JWT-SVID is the short-lived JSON Web Token that SWA issues to carry a workload's SPIFFE ID.